**I paste two or three screenshots into a Claude Code prompt at once. How do I say which one I mean? And can Claude treat a pasted image as a file?**

Claude Code 2.1.83 (March 25, 2026) addressed both. Pasting an image began inserting an `[Image #N]` chip at the cursor, a numbered placeholder that lets you reference the image positionally in your prompt. You can write a sentence about the old layout, paste that screenshot there, then do the same for the new layout.

The release also let Claude reference the on-disk path of clipboard-pasted images, so it can use them in file operations.